Getting into a Zoom webinar that requires registration takes an API call before the join. The app POSTs the person's `email`, `first_name` and `last_name` to `https://api.zoom.us/v2/webinars/${webinarId}/registrants`, authorized with a Bearer access token. From that response it takes `response.data.registrant_id` and hands the value to the Web SDK when joining. The Meeting SDK webinars reference in the Zoom plugin for Claude calls this value the registrant token and sends it in the `tk` parameter:

```javascript
const registrantToken = response.data.registrant_id;

await client.join({
  // ... other params
  tk: registrantToken,
});
```